**Q: I have a little `ssh.cmd` wrapper on Windows, and Code sessions in Claude Desktop stopped using it. Bug?**

That was intentional. Claude Desktop v2.37337.1 (2026-10-13) changed SSH in Code on Windows to use only an `ssh.exe` found on `PATH`. A wrapper script named `ssh` is no longer run, whether it is a `.bat`, `.cmd`, or `.ps1` file, so rewriting your `.cmd` as a PowerShell script won't bring it back. Make sure an actual `ssh.exe` is available on `PATH`, and don't count on anything the wrapper used to do before connecting. The change was announced for Windows only.